**Application assignment for Claude Code gateway sign-in**

Application assignment at the identity provider decides who can sign in to an LLM gateway with a company account from Claude Code v2.1.347 or later. After registering Claude Code as a client, the administrator assigns that application to the users or groups who are allowed to use the gateway. Microsoft Entra ID calls for particular care, since it lets everyone in the tenant sign in until the application is restricted.